**Which plugin defaults survive a manifest entry in Claude Code**

Some default locations in a Claude Code plugin stay active even after `plugin.json` declares more of the same component. The files `hooks/hooks.json`, `.mcp.json` and `.lsp.json` are read first, and the manifest's declarations are then combined with them, which is the merge behavior of `hooks`, `mcpServers` and `lspServers`. The `skills/` directory also goes on being scanned, with any extra directories loaded next to it. That additive behavior belongs to the `skills` key.